**Q: I'm writing a parser for the reply I get after enabling a federation rule on a workspace via the Claude API. What does a successful response look like?**

A 200 from the beta Add Federation Rule Workspace endpoint (`POST /v1/organizations/federation_rules/{federation_rule_id}/workspaces`) returns a `BetaFederationRuleWorkspace` object. An example response, with placeholder values:

```json
{
  "created_at": "2024-10-30T23:58:27.427722Z",
  "created_by_actor_id": "created_by_actor_id",
  "federation_rule_id": "federation_rule_id",
  "type": "federation_rule_workspace",
  "workspace_id": "workspace_id",
  "workspace_name": "workspace_name"
}
```

The example has six fields: `created_at`, `created_by_actor_id`, `federation_rule_id`, `type`, `workspace_id` and `workspace_name`. Note that `type` holds the value `"federation_rule_workspace"`, which differs from the object's name. Because the endpoint is idempotent, enabling a rule that is already enabled for that workspace returns the existing enablement.